**Q: `plugin_ids_removed` came back empty on a profile update in the Compliance API feed. So no plugins were removed, correct?**

Not necessarily. On the `ccr_agent_proxy_profile_updated` activity from `GET /v1/compliance/activities`, the optional `plugin_ids_removed` array lists the plugins that the update removed from the Claude Code agent proxy profile, and it follows the same rules as `plugin_ids_added`. Entries look like `"plugin_01HX..."`, come in sorted order, and are capped at 100. The array is empty when nothing was removed, but it may also be empty for an organization that uses customer-managed encryption keys, or when it is not known whether the organization does. Check `plugin_ids_incomplete`, which indicates whether either list may omit changed plugins; events recorded before these fields existed do not include it.